**Q: I assumed `Text` was the only way to get words into my Claude Code mod's pane, so I've been restyling my already formatted notes by hand. Is there a better way?**

Yes. Claude Code mods have three elements that put words on screen, and `Text` is only one of them. Use `Text` when your mod decides the styling itself. Use `Markdown` when the content is already formatted, as your notes are. Use `Link` for a URL.

```javascript
Text({ bold: true, children: ['bold'] })
Markdown({ text: '## Release notes' })
Link({ href: 'https://code.claude.com/docs', label: 'Claude Code docs' })
```

`Markdown` takes its content in the `text` prop, not in `children`, which is different from how `Text` receives its string.